**`ConversionError`, `to_h` and relaying output in the Anthropic Ruby SDK**

`ConversionError` is what a typed reader on an SDK model raises for a value that failed coercion, though `model[:key]` still holds the raw value. Because of this, the repository's CLAUDE.md says that code relaying API output into a new request should carry across the model itself, or a copy of its raw hash, rather than rebuild the data from typed readers. The hash returned by `to_h` is the model's live storage, so it needs a `dup` before anything in it is changed.